When the file stored through the Claude Files API is a picture rather than a PDF, only one value in the Ruby content block changes. The source remains `{ type: "file", file_id: file.id }`, with `file` coming from `client.files.upload` in the Anthropic Ruby SDK (version 1.64.0 or later, not beta). The outer block type switches from `"document"` to `"image"`:

```ruby
{ type: "document", source: { type: "file", file_id: file.id } } # a PDF
{ type: "image", source: { type: "file", file_id: file.id } }    # an image
```